Lena, a student in a family law clinic, takes on a matter that turns out to involve a court in a neighboring state. She wonders whether she can trust the clinic's deadline tracker for that case the way she does for local ones.

Not without checking. The `deadlines` skill in Anthropic's claude-for-legal legal-clinic plugin bases its calculations and warning thresholds on the jurisdiction set in the clinic's `CLAUDE.md` configuration file. It warns that deadlines, tolling rules, computation-of-time rules and local court practices vary materially by jurisdiction and by specific court. It names three situations that call for extra care: a different state, a specific court's local rules, and a federal vs. state forum question. In any of them, the deadline should be confirmed against the governing rule with the supervisor before anyone relies on it. Lena's case falls under the first.